Eval health checks for a Claude app are gathered in one checklist with five topics: task design, harness design, metrics hygiene, grader design, and whether the eval can detect the change of interest. The checklist applies at three moments. During construction, the runner, grader and case set meet each item by default. For an existing eval, it serves as the verification. For a newly built eval, it is run once more before the first full paid pass.